To learn which settings are in effect in a single Claude Tag Slack workspace after the organization's Slack defaults are factored in, a caller needs the resolved view of `settings`. That view is not produced against a settings level that could not be read; a 503 failure is returned instead. The Claude API gives this view when `include_inherited=true` is passed to its beta Get Slack Workspace operation.

```
GET /v1/organizations/claude_tag/slack_workspaces/{id}
```